A procurement tool gets requests such as "look into these eight suppliers, then summarize the risks." Its agent works through them in one long loop, supplier after supplier, and all of the reading piles up in a single context.

On Claude Managed Agents (beta), this shape of work calls for a multiagent session, in which a coordinator agent delegates pieces to other agents that each have their own context. Two signs point to it. One is that the work splits into independent pieces: several sources to research, many files or records to process, or anything phrased as "look into N things, then summarize." The other is that a single piece would fill the agent's context with reading.

The supplier request shows the first sign. The smallest fix is a `multiagent` block whose only roster entry is `{"type": "self"}`, which lets the coordinator hand each supplier to a copy of itself.